**Starting Claude Code in auto mode**

Auto mode can be reached in two ways in Claude Code: by pressing `Shift+Tab` to cycle through modes, where it is included by default, or by launching with `claude --permission-mode auto` to begin the session in it. Older scripts or notes may mention a different flag, `--enable-auto-mode`, which Claude Code removed in v2.1.111.